**I made a Claude Code skill called `anthropic-skills:review` in my project and it never loads. Is the colon the problem?**

The prefix is what blocks it. Claude Code sets aside the name `anthropic-skills`, plus every name beginning with `anthropic-skills:`, for skills synced from your claude.ai account (the ones Claude Code downloads from that account rather than reading from files you wrote). Outside a plugin, a skill, custom command, or saved workflow that takes one of those names is not loaded. Look at the notice Claude Code shows at startup: it names the first item you need to rename or edit. Pick a name outside that reserved namespace, and check your commands and saved workflows for the same prefix.